Markifact's Spotify Ads MCP, which powers the Spotify Ads by Markifact plugin for Claude, does more than build campaigns and ads. Its Claude marketplace listing says that it manages three things on Spotify Ads, namely budgets, targeting and audiences, and that it pulls reports. An adjustment to any of these, such as a new budget, waits for the user's approval, a rule the listing applies to every change.